**Two trust rules for Claude Code hooks**

Not every hook in a project falls under the same trust rule in Claude Code. Hooks defined in settings files wait for the workspace trust dialog in interactive sessions and run without it in non-interactive ones such as `claude -p`. A tighter rule than that one exists, and it applies to hooks placed in the frontmatter of a project subagent.